Calling the Claude API isn't an option for the developer who maintains a landscape-quoting tool's back-office scripts, yet she needs Anthropic's file of qualifying companies to compare with her clients.

That file is the eligibility list for zero data retention (ZDR), available once her company accepts the Platform Zero Data Retention terms. It can be obtained in two ways. The first is downloading each version with the API. For a platform that can't use the API, the Anthropic account team can send the list as a file. She should also ask them for that version's ID, which starts with `elst_`, because marking a client as eligible needs it.

However it arrives, the list is confidential under the company's Agreement with Anthropic. It is used only to check eligibility, and shared only with people inside the organization who need to see it to do that work.